**Q: Which endpoint connects a brand-new Slack workspace to Claude? I've searched and can't find one.**

That step is done in claude.ai. The Claude Tag API, a beta for Claude Enterprise organizations, configures and audits Claude Tag (Claude as a teammate in Slack), but it doesn't handle every Claude Tag task. Some stay in claude.ai, and connecting a Slack workspace is one of them.

The connection is also a prerequisite. Before you use the API, Claude Tag has to be set up with at least one Slack workspace or Enterprise Grid. Once that's in place, the API can list your connected workspaces and set up channels in them.